**`agent.source` on `claude_code.subagent_completed`**

`agent.source` is an attribute of the `claude_code.subagent_completed` OpenTelemetry event, which Claude Code logs when a subagent finishes and returns its result. It states where the agent definition came from. The value is `built-in`, `plugin`, or, for a custom agent, the settings source that defined it, such as `userSettings` or `projectSettings`.